An inventory assistant for a bike shop has three jobs to wire up. The counter tablet must show activity live, the backend must pass along questions and stock-lookup answers, and a nightly script must read through what happened.

Claude Managed Agents (beta, header `anthropic-beta: managed-agents-2026-04-01`) covers them with three session event endpoints:

```
GET  /v1/sessions/{session_id}/events         ListEvents
POST /v1/sessions/{session_id}/events         SendEvents
GET  /v1/sessions/{session_id}/events/stream  StreamEvents
```

StreamEvents delivers events over SSE (server-sent events), which fits the live display. SendEvents carries input into the session, such as a user message or a tool result from the stock lookup. ListEvents is paginated and meant for polling, which suits the nightly script. In Go these are `client.Beta.Sessions.Events.List`, `Send` and `StreamEvents`; the streaming method is not named `Stream`.